**So my eval runner has the web page Claude just built sitting in a variable. What are the steps to get it into the results properly? I'm using the claude-api skill.**

There are two steps. First, write the file to disk under the variant directory, which is the folder for the version being tested (`baseline`, or `v<N>` for later versions). For case 3 of the baseline, that could be `baseline/out/case_3.html`. Second, add an attachment entry to the trace turn that produced the file:

```json
{"role":"assistant","content":"...","attachments":[{"kind":"html","ref":"baseline/out/case_3.html"}]}
```

Write `ref` relative to the flow root (`.claude/hillclimb/<flow>/`), which is why the path starts with `baseline/`. Keep the entry on the turn, since the `results.jsonl` row's `attachments` array is for input artifacts. Record the file once; the skill's full viewer renders it from that entry, and the lite report only links the trace.